Semgrep's code analysis engine is described in Anthropic's case study as fast and deterministic, and its rule syntax as LLM-friendly. Together these two properties made it what the case study calls "the perfect foundation for AI-powered AppSec," where AppSec means application security. The approach retains the benefits of precise pattern matching while taking advantage of AI's ability to understand the context of the code being analyzed.